Cache read pricing in Claude prompt caching is a multiple of base input price that varies by model. Claude Fable 5.2, Claude Fable 5.1 and their Mythos counterparts charge 0.025x. Claude Opus 5.6, Claude Opus 5.5, Claude Sonnet 5.6 and Claude Sonnet 5.5 charge 0.05x, and other models charge 0.1x. At 0.025x a read is nearly free and a miss is much more expensive relative to a hit, which is why keep-alive requests that refresh idle entries pay off on those Fable and Mythos models.